Before launching a tool that helps moderate a gaming forum, an engineer is writing a design note on why the team chose Claude Opus 5.5. A teammate asks how the model was tested for safety and what Anthropic decided about releasing it. The engineer has only secondhand summaries and wants the original document.

That document is the Claude Opus 5.5 system card, which covers the safety evaluations and deployment decisions for this model. It is hosted on Anthropic's main website, at https://www.anthropic.com/claude-opus-5-5-system-card.

Its name is easy to confuse with the published system prompt, which is a different resource. The system prompt page shows the instructions that Claude Opus 5.5 uses on claude.ai and the Claude apps. For a question about safety testing, the engineer should link the system card in the note.